Imagine a travel company whose customers know its assistant as Wayfinder. The company moves the assistant onto Claude Managed Agents, a beta feature, and would like to credit Claude without renaming it. Anthropic's branding guidelines let it write "Wayfinder Powered by Claude". This follows the pattern "{YourAgentName} Powered by Claude", which is allowed when the partner has an existing agent name.